The JFrog plugin, JFrog's official plugin for connecting Claude Code to the JFrog Platform, is installed with a single command:

```
claude plugin install jfrog@claude-plugins-official
```

The identifier passed to `claude plugin install` is `jfrog@claude-plugins-official`. After installation and authentication, Claude Code can route relevant requests through JFrog for action.